Grace's client checks on a long translation job ten times a second, and the MCP server it talks to has begun throttling her. She wonders how often she is meant to ask.

The server already tells her. With the MCP Tasks Extension (SEP-2663, created 2026-04-27, Final and preserved as a historical record, with the current specification authoritative), clients poll for completion of a task, an asynchronously processed tool call, by sending `tasks/get` requests. Responses can include `pollIntervalMs`, a suggested interval in integer milliseconds, and clients SHOULD respect it. A value of `5000` suggests one poll every five seconds.

That value MAY change over the task's lifetime, so Grace should take it from the latest response instead of fixing it at the start. Servers MAY rate-limit clients that poll more often than the recorded `pollIntervalMs`, which explains her throttling.